**The ZDR application as the applicant sees it**

Suppose your company uses a product built on Claude Platform, and the vendor says that you must apply to Anthropic yourself for zero data retention (ZDR) on Covered Models. In Anthropic's terms your company is the vendor's "end customer." Events reach you in this order.

First comes a guide called "Apply from a vendor's link." The vendor sends it ahead of anything else so that you can collect what the application asks for. Once you are ready, the vendor creates an enrollment link for the user profile that represents your company. Vendors send links only to customers who need ZDR, meet the application's conditions and are likely to qualify.

Who opens the link matters, because only an admin of your company's Anthropic organization can apply. A company that has no such organization yet creates one from the link.

The link leads to the Verification Portal at portal.anthropic.com. Under **Programs**, you fill in the Enterprise Frontier Safeguards application. That is the correct form even if ZDR is all you need. Your vendor has a related requirement of its own: Anthropic must approve the vendor's company for Enterprise Frontier Safeguards, although the vendor doesn't have to set it up.

If Anthropic has already approved your company, there is no second application. You link the vendor's user profile.

Otherwise, Anthropic reviews your application, which can take several weeks, so plan your dates around that wait. This sequence doesn't apply when the vendor checks and marks end customers itself, which is a separate route.